# Background sessions in Claude Code 2.1.169: flags and `EnterWorktree`

Background sessions in Claude Code began preserving `--ide`, `--chrome`, `--bare`, `--remote-control` and other flags across retire and wake in version 2.1.169 (June 8, 2026). A restriction also applies to them: their edits to a shared checkout are blocked until they enter a worktree with `EnterWorktree`. The same release started telling background sessions about that block, which avoided a wasted, rejected edit before the worktree was entered.